Bringing up a local, conversation-capable Claude Agent SDK agent from the Claude Cookbook takes one command to build and launch it and another to verify it. First change into the compose directory and start the container:

```bash
cd hosting/docker && docker compose up --build -d
```

Then query the health route:

```bash
curl -s http://localhost:8000/health
```

The compose setup also mounts `./sessions` at `/data` so transcripts outlive restarts, and the Python server it launches has no auth. This deployment is Tier 1b, the hybrid tier of the "Hosting your agent" recipe.